Ordering by stability, as used in Claude API prompt caching, assigns each prompt input a position according to how often it changes. A breakpoint here is a `cache_control` marker.

- Content that never changes goes early in the prompt, before any breakpoint.
- Content that changes per session goes after the global prefix and is cached per session.
- Content that changes per turn goes at the end, after the last breakpoint.

The layout follows from prefix matching, in which a change invalidates everything rendered after it.